An accounts-payable agent has to read invoice totals from a supplier's website and enter them into an old desktop bookkeeping program. The developer planned two separate agents with a handoff between them. One request to the Claude API can cover both jobs, using the beta browser and computer toolsets in the Python or TypeScript SDK. Each toolset instance wraps a driver that the developer supplies, one operating the browser and one operating the desktop.

List both instances together, as in `tools=[browser, desktop]` in Python or `tools: [browser, desktop]` in TypeScript. Every call Claude makes carries a `toolset_name` of either `browser` or `computer`. The tool runner, the SDK helper that runs the agentic loop, reads that name and hands the call to the instance it belongs to, so the developer writes no routing code.